# Lab exercise: from an empty feed to a named attester

**Goal.** Before you build a scheduled feed into a security information and event management (SIEM) system, watch one Security posture activity appear in the Claude Compliance API Activity Feed.

**Prerequisite.** Obtain a Compliance Access Key that covers your organization. Either of two scopes is enough: `read:org_audit` or `read:compliance_activities`. Put the key in `ANTHROPIC_COMPLIANCE_ACCESS_KEY`.

**Step 1.** Run this cURL command, which sends the key in the `x-api-key` header. Adjust the date to suit your test.

```bash
curl --fail-with-body -sS -G \
  "https://api.anthropic.com/v1/compliance/activities" \
  -H "x-api-key: $ANTHROPIC_COMPLIANCE_ACCESS_KEY" \
  -H "anthropic-version: 2026-10-21" \
  --data-urlencode "activity_types[]=org_security_control_attestation_updated" \
  --data-urlencode "created_at.gte=2026-10-20T00:00:00Z" \
  --data-urlencode "order=asc" \
  --data-urlencode "limit=5000"
```

**Step 2.** Look at `data`. If the array has no elements, the response is still valid. The feed contains only changes made since it began recording these activities for the organization, so nothing shows until somebody makes or changes an attestation, which is a person's recorded statement about a security control.

**Step 3.** With an empty result, first confirm that your organization has these activities. Then ask a colleague to attest to a control, wait a while, and run the command again.

**Step 4.** Find the new activity and answer two questions.

1. *Who attested?* For an `action` of `attested` with an `actor` whose `type` is `user_actor`, the actor is that person. Compare `email_address` and `user_id` with your colleague's; `ip_address` and `user_agent` are there as well.
2. *When?* In the same case, `created_at` gives the time of the attestation.